**Q: So I'm looking at the StockPilot workshop and wondering how the weekly report decides which products are a "forecast risk." What gets an item onto that list, and what does the report say about it?**

Two product flags and a stock threshold decide it. The weekly-report skill in anthropics/cwc-workshops defines its Forecast Risk section this way:

```markdown
## Forecast Risk
SKUs where promo_next_month=1 or is_seasonal=1 and on_hand < 14d cover.
One line each: SKU, reason, recommended action.
```

The `promo_next_month` and `is_seasonal` flags come from `/mnt/user/data/products.csv`, and they are combined with the computed days of cover, with the threshold at under 14 days. Each qualifying SKU gets a single line that gives the SKU, the reason it was flagged and the recommended action.